A `CodeExecutionToolResultBlock` calls for three branches on `b.Content.Type` in the Anthropic Go SDK: `"code_execution_result"`, `"encrypted_code_execution_result"`, and a default that reads `b.Content.ErrorCode`. This block can appear when another tool in the request lists code execution in its `AllowedCallers`, which `web_search_20260209` and later do by default. The `BashCodeExecutionToolResultBlock` returned by the non-beta `CodeExecutionTool20260521Param` is simpler, being either `"bash_code_execution_result"` or an error.

```go
switch b.Content.Type {
case "code_execution_result":
    fmt.Println("stdout:", b.Content.Stdout, "exit:", b.Content.ReturnCode)
case "encrypted_code_execution_result":
    fmt.Println("exit:", b.Content.ReturnCode, "stderr:", b.Content.Stderr)
default:
    fmt.Println("error:", b.Content.ErrorCode)
}
```